**`client.Post` in the Anthropic Go SDK: what types work for the body and the result?**

The Anthropic Go SDK's `client.Post(ctx, path, params, &result)` pattern, used for undocumented endpoints, accepts four kinds of value on each side.

For `params`, the data you send:

* an `io.Reader`
* a `[]byte`
* an object that `encoding/json` can serialize
* a "...Params" struct defined in the library

For `result`, the variable that receives the response:

* a `[]byte`
* an `*http.Response`
* an object that `encoding/json` can deserialize
* a model (a type) defined in the library

This example sends a map and collects the response as bytes, passing `result` by address:

```go
var params map[string]any
var result []byte
err := client.Post(context.Background(), "/unspecified", params, &result)
```